**Four mistaken beliefs about MCP tunnels, corrected**

Teams that keep a Model Context Protocol (MCP) server on a private network can use an MCP tunnel to let Claude reach it. The beliefs below can derail a plan to do so.

*"Tunnels are only for developers who call the API."*
Two products can use MCP servers inside your private network through a tunnel. One is Claude Platform, where the feature is in research preview, and the other is Claude Enterprise, where it is available.

*"Claude is outside our network, so a tunnel must need a hole in the firewall."*
The direction of the connection is what matters. A tunnel's connections begin inside your network, so you don't add inbound firewall rules for it.

*"Every MCP server should go behind a tunnel for consistency."*
A server that the internet can already reach doesn't call for one. Claude should connect to it directly. Tunnels are for servers that can't have a public endpoint, or for networks that can't admit inbound traffic from Anthropic's IP addresses.

*"One server means one tunnel, however many products use it."*
Count products rather than servers. If the same private MCP server has to work in both Claude Platform and Claude Enterprise, you set up two tunnels, one for each product. Access follows the same pattern: getting it for one product is a separate step from getting it for the other.